Security and compliance teams that already review workloads on Amazon Bedrock can apply the same reviews and policies to agents built with Claude. Anthropic describes this as part of the governance of Claude Managed Agents for Amazon Bedrock, which it announced in public preview. Three controls come included with that service: encryption at rest, IAM (Identity and Access Management) policies, and CloudTrail.